**Spotting a member's approval of an OAuth app**

A new OAuth connection comes into being when an OAuth app asks to connect and a member of the organization approves the request. The connection gets a tagged ID, which the Claude Compliance API reports as `oauth_connection_id`. To find these approvals among the results of `GET /v1/compliance/activities`, look for records whose activity type is `platform_oauth_connection_granted`.